**Does zero data retention eligibility for Claude's progress updates come with any fine print?**

There's one stated condition: restrictions apply to Covered Models. Apart from that, progress updates, the short notes that Claude writes between tool calls, are eligible for zero data retention (ZDR). The feature's display setting is in beta and eligible at the same time.

The endpoint that this applies to is `/v1/messages` used with `thinking`. That's the Messages API request in which you set `thinking.display` to `"updates"` and send the `thinking-display-updates-2026-08-18` beta. Before treating eligibility as unconditional, check whether the model that you call is one of the Covered Models, since the restrictions attach to those.